**Q: I'm new to all this and a little nervous. If I add the Lukka prediction markets connector, Claude could place trades through it, right? And who is Lukka anyway?**

No, access through Lukka Prediction Markets Data MCP is read-only, so the connector retrieves data and doesn't place trades. Lukka is a digital-asset data company that serves institutional clients. According to the connector's listing in the Claude marketplace, it exposes the same prediction market data that is behind Lukka's commercial products. That data covers several venues, including Kalshi and Polymarket, and includes pricing, open interest and volume. You can ask Claude to look up markets or price histories through the connector and read the results.